**New to Claude Tag: where do I ask about an account, and how should I word it?**

I just joined a sales team that has @Claude in its channels. I don't want to ask in the wrong place or get something vague back.

**Answer:** Go to the account's own channel, which needs to have the CRM connected, and ask Claude Tag there each time you have a question about that account or one of its deals. Name the information you are after. Recent activity, open items and where the deal stands are all good things to specify. For example:

```
@Claude what are the open items on this account, and where does the deal stand?
```

Claude replies in the thread, drawing on the CRM record and the channel's conversation.